`/build-dashboard`, from Anthropic's Data Analyst plugin (`data`), gathers real data in one of two ways depending on what is available. If a data warehouse is connected, Claude queries the necessary data and embeds the results as JSON within the HTML file. If the data is pasted or uploaded, Claude parses and cleans it first and then embeds it as JSON in the dashboard.